Publishing a new build of a Claude Enterprise plugin from a pipeline is possible when two conditions hold: the organization owns the plugin, and its marketplace is `manual`. If a member owns it, the Plugins API refuses with `403`. If its marketplace is synchronized from Git, the refusal is `400`, and the repository is the place to edit. When both conditions are met, a key with `write:plugins` calls `POST /v1/organizations/plugins/{plugin_id}/versions` and gets the created version in the response.